A freelance developer is building the server side of a booking app for a yoga studio. She has chosen Convex for the backend and wants Claude to have help made specifically for that platform, preferably from the people who make it. She looks through the plugins on the Claude marketplace for something that fits.

The listing that matches is Convex Backend, and its "Made by" line names Convex. The listing describes the plugin as a "Convex backend skill for building reactive, type-safe, production-grade backends." Those three qualities, reactive, type-safe and production-grade, are the listing's own description of the kind of backend the skill is for. To read the entry herself, she goes to https://claude.com/marketplace/plugins/convex-backend, the page for the Convex Backend plugin on claude.com.